Having Claude reorganize an agent's memory store from past session transcripts is paid for in tokens, priced at the standard API rates of whichever model runs the job. Choosing Claude Sonnet 5.6 means Sonnet 5.6 token rates, and choosing Claude Opus 5.6 means Opus 5.6 token rates. The asynchronous job charged this way is called a dream, part of Claude Managed Agents and currently in research preview on the Claude API.